# How to prepare a department's first week with Claude

These steps are for an admin opening Claude to a new department after a pilot. The aim is Activation: every user completes a first successful task with a connector, the component that gives Claude access to a tool such as Slack or Salesforce.

1. **Confirm who will see which connectors.** Claude Enterprise plans let admins control this by role. Built-in roles show every connector enabled org-wide. Custom roles show only the connectors they include, so check that the department's custom roles list the ones people need.

2. **Reserve time to authenticate.** Claude can't reach a user's tools and data until that user's connectors are authenticated. Place a 10-minute calendar hold on launch day, or line up a rotation of teammates to help with setup.

3. **Have plugins ready.** A plugin packages skills (task instructions for Claude) with connectors. People who install one and run its skills early learn Claude faster, so make the relevant plugins available coming out of the pilot and put directions for using them in the launch communications.

4. **Curate a first session for each role.** Replace the blank page with a one-pager, or a distributed skill, that describes "your first 3 tasks" as a sales rep, PM or analyst.

5. **Book a side-by-side demo.** The department's champion, a power user who helps teammates adopt Claude, performs the same task two ways: as a short prompt with no connectors, and as a delegated task with connectors. The audience sees the outputs differ.

6. **Schedule 1:many training.** Introduce skills, connectors, plugins and recurring tasks by following the Introduction to Claude Cowork curriculum.